The Claude Code Analytics API, which reports an organization's daily Claude Code usage, does not work with keys scoped to a single workspace. Workspace keys fall under this restriction. A personal or service account key can be used only when its scope is the organization; a Console Admin API key or an access token with the `org:admin` scope also works.